**Briefing: The Four Role-Named Components of the Timebase Atlas Plugin**

Besides its eight task components (bind-historian-tags, build-domain, build-library, calculate-properties, connect, explain-model, map-instances and query-atlas), the Timebase Atlas plugin on the Claude marketplace lists a separate group of four: architect, builder, domain-analyst and reviewer. They differ in what they take in and in what they produce.

**domain-analyst** starts from raw material about a domain. That can be a description, interview notes, documents, tag lists, equipment registers or exports. Its output is a structured Timebase Atlas domain summary.

**architect** is the designer. Its input is a domain summary or brief that has been confirmed, and from it the component designs either a domain ontology or a shared library, which is a set of reusable definitions that several domains import. It looks at existing domains and libraries over the Atlas MCP tools and reuses the vocabulary found in libraries.

**builder** carries out a plan once that plan is approved. Working over the Atlas MCP write tools, it creates the domain or library, adds imports, and defines entity types, enumerations, properties and data types.

**reviewer** checks a domain or library and reports its findings while changing nothing. The listing gives it three uses. One comes before a change and asks whether a plan conflicts with or duplicates what already exists, and another is a check made after a change.

Two conditions appear in these descriptions: architect works from confirmed input, and builder works from an approved plan.